**Q: We've run Claude Tag in Slack for a while. Is there a programmatic way for our organization to read the session transcripts, and what do we need for it?**

Yes, through the Compliance API, provided two conditions are both met: your organization is on the Enterprise plan, and it has the Compliance API enabled. With those in place, the organization can read Claude Tag session transcripts, the records Anthropic keeps of each session, through that API.

Don't expect an equivalent view in the interface. No page in Slack or in Claude Tag admin settings shows admins the individual messages people send Claude. The analytics page reports spend, and the Owner-accessible **Activity** page lists scheduled work, memory files, and network events. Separately from the API, members of a channel can read the Slack threads where Claude works.